**Q: Chart sizing settings in the build-dashboard skill: same for line and bar?**

They match. The build-dashboard skill, part of the data plugin in Anthropic's knowledge-work-plugins GitHub repository, has one Chart.js pattern for line charts (`createLineChart`) and another for bar charts (`createBarChart`). Both open their Chart.js `options` object with the same two settings:

```javascript
options: {
    responsive: true,
    maintainAspectRatio: false,
```

So `responsive` is `true` and `maintainAspectRatio` is `false` whichever of the two functions draws the chart. The patterns diverge after those lines: the line chart goes on to set `interaction`, while the bar chart sets `indexAxis` to choose its orientation.